Raising the replica count is optional and specific to Helm in a certificate option change on a Claude Enterprise MCP tunnel. It follows the removal of the first install. You may set the second install's `gateway.replicaCount` to the value that the first install had, and then apply the change. Leaving the count as it stands is also allowed.